**Worked Example: Building a Reviewer-Comments Skill in Claude**

A biologist begins every manuscript revision by breaking up the journal's decision letter. She decides to make this a skill, a set of written instructions that Claude opens when a job matches it, following Claude Academy's AI Fluency for Scientists (beta) course.

Her first message asks only for help with scope:

```
I want to make a skill. Here is what I want it to do: turn a decision letter into a table of reviewer comments.

Help me scope it, so that it is useful, a good use of what you can do, and verifiable. Don't make the skill yet.
```

She reads Claude's answer as advice and objects where it doesn't fit, since she knows her work better than Claude does. The scope she settles on has one comment per row, numbered R1.1, R1.2 and so on. Comments that ask for the same thing are grouped, each is marked as new analysis, a text change or a rebuttal, and an empty column is left for her response. Every comment stays word for word, which allows her to check the table against the letter.

Next she writes, "Now write the skill. Show me the markdown instructions before you save it." She cuts the confusing and unnecessary lines, then tells Claude to save the skill under a name she will remember. Had Claude been unable to save skills for her, she would have asked it for a step-by-step guide.

Finally she takes an optional step and requests a trigger, meaning a slash command or short phrase that runs the skill on demand. She asks Claude for a short one and has it tell her exactly what to type.